**Admin checklist: testing a model policy change in Claude Code**

Use this after changing model access or the organization default model in the claude.ai admin console on a Claude Enterprise plan. Restrictions need Claude Code v2.1.187 or later, and the organization default needs v2.1.196 or later.

**Confirm the session type first.** Organization restrictions reach only sessions on the Anthropic API and LLM gateway deployments. A tester using a gateway credential, company sign-in or another provider won't be affected, and those sessions need the `availableModels` allowlist.

**Test a blocked model.** Type `/model <name>` for a restricted model. Expect this rejection, with the current model unchanged:

```
Model '<name>' is restricted by your organization's settings. Run /model to choose a different model.
```

**Test an allowed model.** If it still can't be selected, inspect `availableModels`. A model is selectable only when that list permits it and the organization hasn't restricted it.

**Relaunch before judging a new default.** Claude Code reads the organization default once at startup, so an open session won't show a change until the next launch. When the default doesn't override user selection, that first interactive launch can also clear the tester's `model` key from user settings, one time, to let the new default apply.

**If Default resolves to an unexpected model,** look at the checks the default has to pass:

- When `enforceAvailableModels` is set under default prefix matching and the default isn't on the `availableModels` list, it is remapped to a listed model if the member can use one.
- When the default is restricted or unavailable for that account, it is skipped. Another role default or the organization-wide default can take its place, and failing that, Default resolves as it would with no organization default.